**Preparing the app's own sign-in first**

Noor maintains the model gateway at a fintech company. A colleague plans to have the corporate identity provider connect users to a reporting server automatically, and asks whether the way staff sign in to Claude Desktop has to change.

It may. **Auto-connect with your identity provider** (`oauth.enterpriseManaged`, Claude Desktop 20.10192.0 or later, managed MCP servers set to **Bring your own client**) needs users to sign in to Claude Desktop with `openid`, `profile`, `email`, and `offline_access` in `scopes`, using one of two configurations:

- **`inferenceIdpOidc`**: set `bearerTokenType` to `access_token`. The gateway then gets the user's access token in place of the ID token, so prepare the gateway first.
- **`bootstrapOidc`**: use a `clientId` of its own, not the one in `inferenceIdpOidc`.

The team picks `inferenceIdpOidc`, so Noor readies her gateway for access tokens before the setting goes out.